Code Simplifier is an agent in the PR Review Toolkit plugin from the claude.com marketplace. It suggests improvements that make code clearer, and it does so while preserving functionality. Its focus area within the six-agent suite is simplification opportunities.